The finance lead at a logistics firm asks a simple question: now that engineers use Claude Code through the company's LLM gateway (a service that forwards model requests to a provider), which bill will the usage land on? Several engineers also have claude.ai subscriptions, so she expected those to cover it.

For Claude Code requests sent while a gateway credential variable or `apiKeyHelper` is active, the subscriptions are not used. That traffic is charged per token, and the payer is whoever owns the credential that the gateway forwards upstream. That could be the organization's Anthropic Console account. When the gateway routes to a cloud provider, it could be the firm's Amazon Bedrock, Google Cloud's Agent Platform, or Microsoft Foundry account.

An engineer who sets only `ANTHROPIC_BASE_URL`, with no gateway credential or company sign-in, is an exception: a saved claude.ai login remains active, and the subscription's billing applies.